The ux-copy skill of Anthropic's Design plugin has a pattern for empty states, the text shown where there is no content yet. The structure is what this is + why it's empty + how to start. As a model, the skill offers this wording: "No projects yet. Create your first project to start collaborating with your team."